With a terminal already open, the developer behind a wedding venue's booking tool is ready to shut down the containers that let Claude look up event dates. The containers come second. Removing an MCP tunnel in Claude Enterprise begins in claude.ai, not on the server.

An Owner (Owner or Primary Owner) opens **Organization settings > Connectors** at `https://claude.ai/admin-settings/connectors` and removes every custom connector that points at the tunnel domain. If the venue set up one connector for the calendar and another for the guest lists, and both use that domain, both are removed. Only after that is finished does the developer stop the tunnel stack, since each removal step must be complete before the next. Archiving the tunnel and deleting the stored credentials follow after that.